**Plugins in Claude**

A plugin in Claude is a single package that bundles skills, connectors, and sub-agents. Plugins customize how Claude works for a person's role, team, and company, and they are available on all Claude plans. Because the pieces arrive together, a user who adds a plugin has a ready-to-go setup from the first conversation and does not have to configure each skill, connector, or sub-agent separately.